Workspace access, billing and bulk deletion are three areas where Claude has no power when it works with a legal team's data through the Sandstone connector. A user who asks Claude to alter who can enter the workspace, adjust anything in billing, or remove records in bulk is asking for something the connector excludes. Sandstone states these limits in its listing on the Claude marketplace.